**State model: one variable drives a message thread client**

A client for message threads (Claude Messages API, beta) needs a local `history` list holding every message and one piece of state, `last_id`, the `id` of the latest response. A thread is the server's short-lived copy of the conversation.

| State | Operation | Request carries |
| --- | --- | --- |
| No `last_id` yet | Create | Full conversation, `system`, `tools` |
| `last_id` is set | Continue | New messages and `last_id` |
| Continue returned `thread_not_found` | Replay | A new create with everything |

```python
def create(history):
    return client.beta.messages.create(
        model="claude-opus-5-6",
        max_tokens=1024,
        system="You help plan garden layouts.",
        messages=history,
        thread={"type": "create"},
        betas=["message-threads-2026-08-12"],
    )

def resume(new_messages, last_id):
    return client.beta.messages.create(
        model="claude-opus-5-6",
        max_tokens=1024,
        messages=new_messages,
        thread={"type": "continue", "previous_message_id": last_id},
        betas=["message-threads-2026-08-12"],
    )
```

In this Python SDK code, `create` is the request you would send without threads, plus the `thread` field and the beta header. An agent with tools passes `tools` here too. The API files the conversation and Claude's reply under the returned `id`.

`resume` has no `system` or `tools`, because the thread retains them from the create request. Including either on a continue request, even as `null`, produces a 400 error.

After any successful call, overwrite `last_id` with the new response `id`. When `resume` fails with HTTP 404 and the code `thread_not_found`, make sure `history` includes the pending messages and call `create` again. Later turns then chain from that response. No state depends on elapsed time, since the 404 tells the client when to replay.